Half a day is budgeted on a subtitle-generation service's sprint board for a new control that lets studios connect their Claude organization for billing. The service already has a working Claude login control built from Anthropic's sample.

The markup takes two edits, because the sign-in button and the Linked billing button of Claude Platform OAuth share one design. The `href` changes from `/auth/claude` to `/claude/billing/link`, and the words change from "Sign in with Claude" to "Link your Claude organization":

```html
<a class="claude-button" href="/claude/billing/link">
  <!-- same logo <svg> as in the sign-in sample -->
  Link your Claude organization
</a>
```

The `claude-button` class and the logo SVG stay as they are, and the button CSS is still needed. The new `href` points to the service's back-end route that starts the approval. Claude Platform OAuth is in beta, can change its endpoints, parameters and behavior, and might not be suitable for production use.